# What approving a Connector Request changes

In the Claude Admin API, `POST /v1/organizations/connector_requests/{directory_connector_id}/approve` settles the requests that members have made for one connector from the connector directory. It is part of the beta Connectors API for Claude Enterprise organizations, which excludes Claude Platform (Claude Console) organizations and those with HIPAA readiness enabled.

The call first makes the connector available. It behaves like an owner who enables the connector in claude.ai and picks no options. The new Connector takes the name and URL of the directory listing, has no managed sign-in, and has no RBAC Role assignment. Members whose role grants all connectors can therefore start using it immediately.

The call then answers the people who asked. All waiting members are approved together, under a single new `resolution_id`, and the Admin API key that made the call is recorded as `resolved_by`. If a Connector Request Block was keeping members from asking for this connector, it is removed. The response carries the enabled Connector's ID in `connector_id`.

How much of this happens depends on the starting state. An organization that already has a Connector for the listing gets no second one, and the waiting members are approved against the existing Connector. The endpoint accepts a request whose status is `pending` or `approved`. For one that is already `approved`, with the Connector still in place, nothing is enabled and the only effect is the removal of any block.